Two scripts at an online bookstore share the same flaw but show different symptoms. Both pipe a generated body into `ant`, the Anthropic CLI for the Claude API. One stops with a `Required flag` error. The other returns a new agent, which later turns out to have no system prompt.

In both runs `ant` missed the body: it checks stdin once, waits at most 10 ms, and skips stdin if nothing has arrived. What follows depends on the flags. If a required field is missing, the command usually fails with `Required flag`. Otherwise the request goes out without the body and with no warning, so success is no evidence that the body arrived.

The fix is to have the body ready at startup:

```sh
ant beta:agents create --name "Recommender" --model '{id: claude-sonnet-5-6}' < prompt.yaml
```

`--debug` prints the request body to stderr in full, so its output needs checking before it is shared.